**Pull requests that the Claude Security sample workflow doesn't scan**

The sample workflow in the Claude Security plugin's GitHub Actions guide lets two kinds of pull request pass with no vulnerability scan. A draft pull request from a branch of your repository passes unscanned until you mark it ready for review. A pull request from Dependabot passes unscanned too, so review its changes yourself. The Claude Security plugin is a Claude Code plugin for multi-agent vulnerability scans.